# Five lint rules for Managed Agents configuration files

A team that keeps its Claude Managed Agents (beta) definitions in version control can catch several multiagent mistakes in CI. In these rules, the coordinator is the agent that delegates within a session, the roster lists the agents it can delegate to, and dynamic workflows let an agent start a run for work with many pieces.

**Rule 1: roster in the wrong place.** Flag any roster found in the arguments to `sessions.create()` or inside `tools[]`. The only correct home is the top-level agent field `multiagent`.

**Rule 2: nested delegation.** For every rostered agent, look up its own definition and fail the build if it has `multiagent` set. The API rejects such a create or update as a validation error, for either `multiagent` type and even when that agent's workflows are disabled. Only the session's coordinator delegates.

**Rule 3: `workflows: null`.** On the `multiagent_20261001` type, warn whenever this value appears, since authors may read it as "off". Sent when creating the agent or switching it to this type, it leaves workflows enabled. Sent in an update, it enables them. Turning them off takes `workflows: {"type": "disabled"}`.

**Rule 4: `workflows` missing.** A new `multiagent_20261001` agent gets workflows by default, but the recommended practice is to write the setting out anyway. Require the key in every definition of this type.

**Rule 5: workflows on, prompt silent.** The `workflows` setting only grants the ability to start a run. A line in the `system` prompt is what tells the agent when to start one, and workflows should not be on without it. A linter cannot judge prose, so have this rule request a human review of the prompt for every agent whose workflows are enabled.